An owner deciding on an ad change needs a few things in view at once: what is changing, named exactly as in the ad account; what it costs per month at current settings; what it will cost per month afterward; the net monthly dollar change with the expected effect on results; and whether and how it can be undone. Those answers fill the lines Change, Costs today, After, Net and Reversible, followed by "Proceed?". This dollars-first layout, meant to be decided on without scrolling, is the approval block that the ad-manager skill's Change Playbook in Anthropic's small-business plugin has Claude use for every change.